Claude's cloud browser runs on Anthropic's servers and is in beta, with a gradual rollout on Pro, Max, and Ultra plans. It may already be back under Claude's control while the user is still signed in to a site. A user who doesn't want Claude acting as them should take control again and sign out, both from the site and from any account used to sign in to it, such as Google or Apple.